**Writing up an audit of a Claude API eval, and I've filed "judge gives different grades on identical outputs" under low-priority noise. Right bucket?**

Move it up. A non-deterministic judge belongs with the most serious eval defects, those likely to make the numbers actively misleading. It shares that level with infrastructure errors scored as failures, "no answer" conflated with "negative", reachable ground truth, gold derived from a model under comparison, a split selected by score, and a noise floor larger than the effect sought. The lower bucket is for issues that add noise or limit generality without flipping conclusions. Put the judge finding near the top of the report, and cite the case ID or transcript line that shows the inconsistent grading.